**Q: Can my existing production logs tell me if the Claude API is enforcing preserved thinking on us, without new test calls?**

Yes, the responses you already receive are the place to confirm it. Preserved thinking is the check that a replayed `thinking` block still matches the conversation before it. One signal is 400 errors from this check on some requests. The other needs the `thinking-binding-controls-2026-08-01` beta header sent alone, without `prefix_mismatch_behavior`: a request that got no error then carries a `thinking_mismatch_allowed` entry for each block that failed. On Claude Fable 5.1, Claude Opus 5.5, Claude Sonnet 5.5 and Claude Haiku 5.5 with the field unset, one result promises nothing about later requests.